# Review of a team runbook for Claude Code

A teammate submitted this draft. The team runs Claude Code v2.1.260 or later, partly in non-interactive mode (`-p`).

```text
1. /pr-comments 1234      to read reviewer feedback
2. /reload-plugins        in -p mode, to pick up a plugin's new MCP server
3. /rename <full PR description, about 600 characters>
```

**Step 1: replace it.** `/pr-comments [PR]` was removed in v2.1.91, so the team's versions don't have it. On older releases it fetched and showed comments from a GitHub pull request, using a PR URL or number or detecting the PR for the current branch, and it needed the `gh` CLI. The replacement is a plain request, such as "Show me the comments on pull request 1234."

**Step 2: it won't do what the note says.** The command does exist in `-p` mode from v2.1.260, as it does in the Agent SDK and the desktop app. On those three surfaces, however, `/reload-plugins` does not apply plugin MCP server changes, which is the stated goal of this step. It also runs there only on input typed directly into the session.

**Step 3: shorten the name.** Using `/rename [name]` in `-p` mode is fine, since the command is available there. The input is the problem. Claude Code limits a session name to 200 characters, and it swaps control characters and most invisible characters for spaces. If that leaves nothing, the result is `That name is empty once invisible characters are removed. Usage: /rename <name>`. A short label suits the prompt bar, where the name is displayed. Running `/rename` with no argument is another option, because Claude Code then generates a name from the conversation history.